# Worked Example: Planning a Wave After a Stall in `/math-proof:siege`

Suppose a run of `/math-proof:siege`, the multi-agent skill of the math-proof plugin, is past round ESC_ROUND. The judge, which writes each round's queries for fresh workers, has no complete proof or refutation of the [GOAL] claim. Its missing statement, the single unproved claim the chain to the goal needs, was attacked in two earlier rounds without progress. Assume no previously proved goal is due for a return.

**Summary.** The judge writes 'main line stalled — no universal progress' and adds one line on what differs from last round's sketch or decomposition. It may not answer the stall with a new special case or with other routes for breadth. Here it keeps the statement and sketches a different mechanism; a different decomposition with a different missing statement was the alternative.

**Budget.** Workers now think with a much larger budget than in the opening rounds. The wave may hold up to {CAP} queries, and most of that cap should be used, aimed at the fully stated missing statement.

**q1 to q3.** The closing task, which asks for a full proof or a counterexample, is saved as q1 and duplicated byte for byte into q2 and q3 with cp. Each starts with 'kind: attempt'. The skill holds three independent tries at one well-posed statement to be worth more here than one try each at three statements.

**The stripped query.** Because two rounds have attacked this statement, one worker gets only the statement and the cited entries' statements. It must derive unaided that the statement completes the [GOAL], then open with an unused first move. A report that the derivation fails, or that the statement is implausible, is a result to act on.

**Elsewhere.** Two queries at most may leave the statement, for routes set aside but not refuted or, in one case only, to check a still-unchecked PROVED step of the chain.